The Chronograph GP plugin for Claude, built for private capital general partner teams, produces five kinds of output from a team's Chronograph data. They are portfolio-company one-pagers, fund quarterly review packs, markup/markdown briefs on valuation changes, TVPI attribution (TVPI is total value to paid-in capital) and budget-vs-actuals analysis, which sets company results against plan.